**The short form used by is-this-a-problem**

`is-this-a-problem`, a triage skill in the product-legal plugin of Anthropic's claude-for-legal repository, defines a short form for an in-the-flow Slack direct message to a product manager. The reply opens with one of three verdicts and then gives the call and its reason in a single sentence. A ⚠️ verdict adds what the look involves and how long it takes, while a 🛑 verdict adds who to talk to and when.

```
[✅ Fine | ⚠️ Needs a look | 🛑 Hold]

[One sentence: the call and why.]

[If ⚠️: what the look involves, how long]
[If 🛑: who to talk to, when]
```